**Cowork: what Anthropic built it for**

Cowork is an Anthropic product that the company says it built "to bring the power of Claude Code to everyone." Its working arrangement divides the labor in two: the user sets the goal, and Claude delivers finished, professional work. Anthropic gave this description when it announced support for plugins, which bundle skills, connectors, slash commands, and sub-agents for use in Cowork.